# Questions and answers: the triage pattern in oncall-kit's INC-2002 fixture

**What is oncall-kit?**
On-Call Kit is an Anthropic repository on GitHub for putting Claude in a team's incident channel, where it investigates alerts and a human decides what to do. Its README calls it a reference implementation that is not maintained and is not accepting contributions.

**Was INC-2002 a real outage?**
No. `test-fixtures/corpus/threads/INC-2002.md` is a test fixture, meaning sample input, and its title labels it "FICTIONAL". The chat thread is made up, and so are the named responder, the date of 2026-05-07 and the technical details.

**What does the thread model?**
It shows triage, the work of sizing up and diagnosing an alert, for a continuous integration (CI) alert named `ci-failure-rate`. The responder begins by acknowledging the alert.

**What evidence is gathered before a diagnosis?**
There are three checks. First, the failure rate is broken down by pipeline and set against the day before. Next, recent releases and merges touching `ci/` paths are examined. Last, the responder reads a single failure log in full instead of relying on its summary.

**What follows the checks?**
The responder states the root cause and then applies a fix. In the fictional case the cause is given as "runner image update broke env var; failures across all pipelines", and the remedy is "pinned previous image."

**When is the incident closed?**
Applying the fix does not end it. The responder resolves INC-2002 only after the metrics have returned to baseline, their normal level, in a final message stamped +41m.